Saving a project file changes its ID in Anthropic's Compliance API. A job that recorded a `claude_proj_file_...` value and uses it after another save therefore holds an outdated ID, even though the file is still there. Calling `GET /v1/compliance/apps/projects/{project_id}/attachments` lists the project's attachments and reveals the ID now in effect. The outdated one usually returns a 404 `not_found_error` with the message `No file is found with the provided id.`